**A resumed `claude -p` run exits with code 1 and Claude never sees the prompt**

One cause of this behavior in Claude Code v2.1.319 and later is a deferred tool call that can't run. A `PreToolUse` hook earlier returned `"defer"`, the call is still pending, and its tool isn't available in the resumed session. Prompts are held back from Claude until that call is run or dropped. To confirm the cause, check how the `result` field opens:

```text
<tool> isn't available, so its deferred call didn't run.
```